Instrumentl is an integration for nonprofits that appears in the Claude marketplace at claude.com/marketplace/plugins/instrumentl. Its tagline reads "Find, evaluate, and manage your grants." The listing invites nonprofits to "make Instrumentl a native part of your AI workflow" and calls it "an intelligent partner that helps you find, win, and manage grants faster, directly in Claude." The page offers an "Add to Claude" button.